**Troubleshooting: input token counts rose after switching to Claude Haiku 5.5**

*Symptom.* An application on the Claude API moved from Claude Haiku 4.5 to Claude Haiku 5.5 without editing its prompts, and its token counts are now noticeably higher than the old cost estimate assumed.

*Likely cause.* Claude Haiku 5.5 splits text with a newer tokenizer, the one it shares with Claude 4.7 and later models. Every model on that tokenizer shows the effect: compared with Claude Haiku 4.5, a given input comes out at approximately 30 percent more tokens. A prompt that measured 10,000 tokens on Claude Haiku 4.5 would land somewhere near 13,000 on Claude Haiku 5.5.

*If the increase isn't exactly 30 percent.* Some deviation is expected, because the precise growth is determined by the content of the text. A measurement above or below 30 percent doesn't by itself point to a bug.

*If multi-turn conversations grew more than the tokenizer explains.* A second change contributes. Thinking blocks are the `thinking` content blocks in a response, and Claude Haiku 5.5 keeps those from all earlier assistant turns in context, where they count as input tokens. Claude Haiku 4.5 kept only the latest turn's blocks. Thinking block clearing removes the older ones.

*Fix.* Count the prompts' tokens again for Claude Haiku 5.5, then review each `max_tokens` value and rebuild the cost estimates from the new counts, replacing the figures gathered on Claude Haiku 4.5.